**ThunderPhone connector tools, compared by job**

The ThunderPhone connector lets Claude operate a workspace on ThunderPhone, a voice AI platform for phone agents. The table groups tools named in its marketplace listing by the kind of work they support.

| Job | Tools |
|---|---|
| Managing agents | `create_agent`, `get_agent`, `deploy_agent`, `duplicate_agent`, `delete_agent`, `discard_agent_draft` |
| Knowledge bases | `create_knowledge_base`, `add_knowledge_document` |
| Testing | `create_test_scenario`, `generate_test_scenarios` |
| Campaigns | `create_campaign`, `add_campaign_contacts`, `campaign_action`, `get_campaign_stats` |
| Call review | `get_call`, `get_call_transcript`, `get_call_grade`, `get_call_audio_url`, `export_calls` |
| Account and integrations | `get_billing_summary`, `create_webhook_endpoint`, `create_integration`, `create_mcp_server` |

The first three groups concern the agent itself: its creation and deployment, the documents in its knowledge base, and the scenarios used to test it.

Campaign tools and call-review tools differ in their unit of work. The campaign group creates a campaign, adds its contacts and retrieves its statistics. The review group deals with calls, and the listing names five things it covers: status, transcript, grade, recording link and exports.

The final group serves the account as a whole. Through the connector, Claude can check balance and pricing and can manage webhooks and integrations. Searching the ThunderPhone docs is another capability that the listing describes alongside these account tasks.